An Owner who no longer wants members of a Claude Team or Enterprise organization to see plugins from Anthropic's directory, or from a partner's catalog, can drop that whole source. Catalog sources are recognizable under **Marketplaces** in **Organization settings**: the word **Catalog** sits below the name, and the **Sync** column says **Managed by Anthropic** or **Managed by** the partner. The action in the menu at the end of the row is **Remove from organization**, and it's confirmed with **Remove** in the **Remove source** dialog.